Through athletedata, a plugin in the Claude marketplace, Claude can take actions in several apps as well as read from them. The listing says Claude can schedule and move workouts in intervals.icu and TrainingPeaks, create strength routines and log workouts in Hevy, log meals, and add training to the user's Google Calendar.